**Am I right that I have to list the memory beta value in `betas` myself when I use `anthropic_beta_memory_store`?**

No, you can leave it out. The `anthropic_beta_memory_store` data source in the Anthropic Terraform provider always sends `agent-memory-2026-07-22` in the `anthropic-beta` header. The `betas` argument is optional and takes a list of strings. Whatever you put there is sent in addition to `agent-memory-2026-07-22` and to the values in the provider's own `betas`. The header therefore draws on three places: the fixed memory value, the provider-level list and the data source's list. A block that sets only the required argument still sends the memory value:

```hcl
data "anthropic_beta_memory_store" "example" {
  memory_store_id = "memstore_..."
}
```